In a folder without saved trust, Claude Code can skip an MCP server's `headersHelper`, since it is a shell command. The server still connects, using its static `headers` alone. Where the refusal shows up depends on the mode: interactive sessions record it in the debug log, and non-interactive runs print one line for each affected server. That line contains `headersHelper not run — this workspace has no persisted trust`.